Comparing options and narrowing down to a shortlist are two situations a car buyer may be in. For either one, a Claude marketplace listing claims that its app turns a person's real-world needs into confident car-buying decisions. That claim belongs to the page for CarGurus, a plugin that finds new or used cars from a plain-language description of what the buyer wants.